**Q: I turned on PR Steward and never picked an environment for it, at the org level or on the repo. So what is it actually running in?**

When you haven't selected a **Default environment** under **Where it runs** on the **Claude Ship** page and the repository has no override in its **Edit** dialog, PR Steward can use your Claude organization's default environment. A self-hosted default is an exception: you have to select it, or another environment, for PR Steward explicitly.

If your organization has no default at all, PR Steward runs in an Anthropic-hosted environment that has no setup script and no environment variables. Builds that depend on either need an organization-shared environment selected for PR Steward.